**Before I add the Sentry connector to Claude, I'd like to know which of its tools can actually change things in Sentry. Which ones create or modify data?**

Five of the tools in the Sentry connector's Claude marketplace listing create or update something. The three creation tools are `create_team`, `create_project` and `create_dsn`. The two update tools are `update_project` and `update_issue`. Projects appear in both groups, so the connector can make a new project and also update one. Teams and DSNs have a creation tool but no update tool in the list, while issues have an update tool but no creation tool.